Before opening an editor, a front-end developer wants to sketch a single page on which a colleague can read a draft, work through feedback and take away the result. The document-critique template in the playground plugin (part of Anthropic's claude-plugins-official repository on GitHub) divides such a page into three areas. The left side holds the document content, with line numbers and suggestion highlighting. The right side holds the suggestions panel, a filterable list offering Approve, Reject and Comment. Across the bottom runs the prompt output area, which covers approved and commented items and has a Copy Prompt button. This arrangement follows the plugin's general idea of a playground, a self-contained HTML file in which the user works with controls, sees the effect, and then copies the generated prompt back into Claude.